`allowed_hosts` is the list of reachable hosts for a Claude Managed Agents environment that uses `limited` networking. Every site a job reads through the web tools, `web_search` and `web_fetch`, has to appear in it. The list's effect is wider than those two tools, however: a host placed there becomes open to the sandbox as well.